To find the request limit while calling the Claude API through an OpenAI SDK, read the `x-ratelimit-requests` response header. A client written for OpenAI may look for the value under a longer name and come up empty, since Anthropic's OpenAI compatibility layer does not send `x-ratelimit-limit-requests`. The limits themselves follow Anthropic's standard limits for the `/v1/messages` endpoint.